The rule for picking a Claude model is short: the right model is the cheapest one whose output you would actually ship. Applied to a two-sentence definition, the rule lands on Claude Haiku 4.5, which is plenty for that job. Applied to drafting a regulatory response, the same comparison across models would probably end on Claude Opus 5. The evaluation keeps the same shape each time, and only the winning model changes with the task.